**Adding Claude's memory tool in Java**

*An older snippet I half remember had the memory tool on the beta client. Do I have to route through `client.beta()` to use it in the Java SDK?*

No. The memory tool is non-beta in the Claude API Java SDK, so a regular `client.messages()` request carries it. The class is `MemoryTool20250818`, and it lives in `com.anthropic.models.messages`:

```java
import com.anthropic.models.messages.MemoryTool20250818;
```

Add it on the request builder with one call. The tool's own builder needs no arguments here:

```java
.addTool(MemoryTool20250818.builder().build())
```

Take `MessageCreateParams` from that same non-beta package, because `com.anthropic.models.beta.messages` defines a class with the identical name for `client.beta().messages()`.